**Q: My Zoom REST API call keeps failing and I've been poking at it randomly for an hour. Is there a sensible order to check things in?**

The partner-built Zoom plugin in anthropics/knowledge-work-plugins has one. Its REST API common-errors reference gives a quick diagnostic checklist of seven steps, in this order:

1. Check the HTTP status code.
2. Read the error message.
3. Check the Zoom error code, the numeric `code` field in the error response.
4. Verify authentication.
5. Check rate limits.
6. Test with Postman.
7. Check Zoom's status page at status.zoom.us.

The first three steps use only what the failed response already contains. Steps four and five look at the token, its scopes and the `X-RateLimit-Remaining` header. Postman then separates a code problem from an API problem, and the status page comes last.